**Q: Checking my understanding: in the 3-statement-model skill from anthropics/financial-services, a capital raise shown in financing cash flows should match the movement in common stock on the balance sheet, right?**

Yes. The formula reference for this skill, part of Anthropic's model-builder agent plugin, sets two equity linkages:

```
Equity Raise:         ΔCommon Stock/APIC (BS) = Equity Issuance (CFF)
Year 0 Equity:        Equity Raised (Year 0) = Beginning Equity (Year 1)
```

The first says that the change in Common Stock/APIC (additional paid-in capital) on the balance sheet equals the equity issuance reported in cash from financing (CFF). The second handles the opening period: whatever equity is raised in Year 0 becomes the beginning equity for Year 1. Both apply unless the user specifies otherwise.